`AnthropicLimitedAccess` builds on `AnthropicInferenceAccess` in Claude Platform on AWS. It contains every action from that inference policy and adds all Claude Managed Agents actions, which span agents, sessions, environments, vaults, memory stores, webhooks and self-hosted environment work. It also allows `AssumeConsole`, the action for opening the Claude Console, but only under a condition. Attach this managed IAM policy when one principal has to run inference and use the whole Managed Agents action set.